**Q: We had to re-run the morning pulse in Claude for Manufacturing after a late export arrived. My understanding is that the re-run replaces that day's data instead of duplicating it. Correct?**

That is correct. The morning-plant-pulse skill is idempotent, meaning a re-run overwrites that day's record on the same dashboard. It stores one day record per production day, keyed `<site>_<YYYY-MM-DD>`, in the dashboard's own `pulse_days` collection, so a second run for the same site and date writes to the same key. Those stored day records are also where the week-over-week movers come from. The skill tells Claude to take them from the records and never from a prior page.